The agent toolset in Claude Managed Agents (beta) includes a `read` tool, enabled by default, and discovery of skills in a mounted GitHub repository relies on it. For each skill found in `.claude/skills`, the agent gets a name, a description and a path in the sandbox. Once a task matches one of them, the agent reads that skill's `SKILL.md`, plus any scripts and resources shipped with it. Disable `read` and the agent loads no repository skills.